**Q: I'm building drift alerts on our Claude Tag Slack workspaces. A newer `updated_at` means somebody changed a setting, doesn't it?**

Not necessarily. In the `anthropic_beta_claude_tag_slack_workspaces` data source of the Anthropic Terraform provider (public beta), `updated_at` is the time Claude Tag's record of the workspace last changed. It moves on every change to a setting, but it can also move when something changes that no response holds. A later value therefore tells you to read the workspace again; it does not establish that a setting changed. There is also a change it does not track: attaching or detaching a Bundle does not by itself move `updated_at`.